**Why Claude acts differently from one Slack channel to the next**

An engineering channel and a sales channel can get quite different behavior from the same Claude agent in Slack, with their own tools, conventions and output formats. This happens because Claude Tag applies its settings per scope rather than per user. Each channel counts as a scope, as does each workspace, and the entire organization is one as well. A person looking to change how Claude Tag works adjusts one of those scopes, not a profile tied to their own account.